`release: 1.2.3` is an example of a line that belongs at the top level of `cma-server-values.yaml` when installing self-hosted Claude Managed Agents on Kubernetes. Its value should match the version you used as the image `TAG`. Leaving it out doesn't break the initial install. The cost appears later, because the chart then turns down every `helm upgrade`, even one that merely adjusts a setting.

```yaml
release: 1.2.3
```